**Four labels for a monitoring panel**

Lena, a front-end developer at a game studio, is building colored badges that show what each agent thread is doing. She coded two cases, busy and not busy, and her panel went blank on a value that she hadn't expected.

A session thread in Managed Agents (beta, Claude API) is an execution thread within a session, and its `status` field reports the thread's current execution status. The field takes one of four values: `"running"`, `"idle"`, `"rescheduling"` or `"terminated"`. Lena's badge component needs a branch for each of them.

The `status` field is part of the `BetaManagedAgentsSessionThread` object, which `POST /v1/sessions/{session_id}/threads/{thread_id}/archive` returns. None of the four values is an archived state. For an archived badge, she reads `archived_at`, which holds the archive time or null when the thread is not archived.